**Bedrock customer here. Did November 30, 2026 hit me?**

*We run Claude Sonnet 4.5 via `bedrock-runtime` and I only just heard about the retirement.*

That retirement didn't remove the model from your platform. The November 30, 2026 date for Claude Sonnet 4.5 (`claude-sonnet-4-5-20250929`) applied to Anthropic-operated platforms: the Claude API, Claude Platform on AWS, Claude Models on Google Cloud (Anthropic managed) and Microsoft Foundry. Amazon Bedrock is partner-operated and sets its own retirement schedule, and the model remained available on `bedrock-runtime` with deprecated status. Deprecated means functional but no longer recommended, and deprecated models are likely to be less reliable than active ones. Check the Amazon Bedrock (`bedrock-runtime`) model table for the dates that apply to you. Claude Platform on AWS is a separate offering, where the November date did apply.